Anthropic checks your customer-owned storage buckets daily, and a bucket that fails that check or passes it again triggers what the Claude API's organization webhooks beta calls a customer-owned storage event. A different situation has its own group. If your key management service (KMS) keeps refusing one of your customer-managed encryption keys, or the key starts working again, the notification is an encryption key event. An endpoint gets the types that you list in its `enabled_events`.